**Who can reach Claude Code over iMessage**

With the iMessage channel plugin running on macOS, a message you send to yourself arrives in your Claude Code session with no access setup, because self-chat skips the sender allowlist, the gate that screens direct messages. Other contacts are treated differently and stay blocked until you add each one's handle, meaning a `+country` phone number or an Apple ID email. Telegram and Discord use pairing for their allowlists, but iMessage does not. The command that admits another contact to this research preview channel is `/imessage:access allow`, followed by the handle.